**Can I replace `option.WithConfigQuiet` with `option.WithConfig` across our Go codebase without changing behavior?**

On the Anthropic Go SDK v2 (API version `2026-10-21`), yes. `option.WithConfigQuiet` existed in v1 to suppress a warning that the SDK logged. That warning is gone in v2, so `option.WithConfigQuiet` now does what `option.WithConfig` does and is deprecated. On v1 the rename would stop suppressing the warning, so make the swap with or after the upgrade.

While editing those call sites, remember that `option.WithConfig` is a credential option. Passing it to `anthropic.NewClient` together with another one, such as `option.WithAPIKey`, makes every request from that client fail.